One helper function builds every follow-up request in a school's timetable planner, and it copies only the message history and the tool list. The planner recently added code execution and a connection to an MCP server, so the developer checks whether the helper is still complete.

When a Claude API response has `stop_reason: "tool_use"` and mixes calls to the planner's own functions with a waiting server tool, the usual follow-up contains the assistant content unchanged, a user message of only `tool_result` blocks, and the same `tools`. Two cases need one more field. If the response includes a `container`, from the code execution tool, the follow-up sends the container's ID back. If the waiting block is an `mcp_tool_use` block, the follow-up sends the same `mcp_servers` as the earlier request. The helper should cover both cases.